**Deal work and analyst basics in Cowork**

Reviewing transaction documents, assembling comparable company analyses, and preparing pitch materials are deal tasks that Anthropic's Cowork addresses with its Investment banking plugin. The more general groundwork of a finance analyst, such as researching markets and competitors, building financial models, and creating and quality-checking PowerPoint templates, is supported by another Cowork template, the Financial analysis plugin.